Lena manages a climbing gym and has booked a member to film a casual phone video about it on Saturday. She still needs lines for him to say, an opening that catches attention, and ideas for single-image and swipe-through ads to run alongside the video.

The marketplace listing for "Ads Creation & Copy - Automations.app", a Claude marketplace plugin, describes three kinds of creative work that fit her list. The plugin writes headlines, hooks, and CTAs (calls to action). It designs static and carousel ad concepts. It also scripts UGC (user-generated content) video ads.

For the Saturday shoot, the UGC script is the piece Lena needs. The hook handles her opening, while the headlines and CTAs supply the short wording. For the image ads, the listing promises concepts in static and carousel form. Lena would begin by giving the plugin the gym's website URL, an offer, or a brand kit.